**Q: When Claude requests three tools at once, should my Ruby MCP client send three separate messages with the results?**

Send one. After running the tools, the Ruby Model Context Protocol (MCP) client tutorial appends Claude's response as an `assistant` message, then puts all tool results together in a single `user` message, and only then calls Claude again:

```ruby
messages << { role: "assistant", content: assistant_content(response) }
messages << { role: "user", content: tool_results }

response = chat(messages, available_tools)
```

`assistant_content` is the tutorial's helper that converts response blocks back into request parameters, `tool_results` is the array of `tool_result` hashes, and `chat` calls Claude with the tools. Every `tool_use` needs a matching `tool_result`, so your array should have three entries.